**Q: I listed a symlink in `allowedWorkspaceFolders`, yet Claude Desktop refuses to open an SSH session in the folder it points to. Why?**

On an SSH remote host, Claude Desktop leaves out some symbolic links listed in `allowedWorkspaceFolders`, for example a link inside another listed folder. It then refuses to start a session in a folder that only such a link allows. Check where the link leads. If the target is an ordinary folder that users should work in, list that real folder instead of the link. If the target is an SSH user's home, a folder that contains a home, or a hidden folder in a home (or a folder inside that hidden folder), list neither the link nor its target.